**Q: My MCP server still uses the HTTP+SSE transport. Did SEP-2596 break it, or cut short a support period I'd been promised?**

Neither. SEP-2596 (created 2026-04-17) introduces a process and leaves Model Context Protocol behavior unchanged. It gave a Deprecated state and an earliest removal to two features that were already informally deprecated: the HTTP+SSE transport, and the `includeContext` values `"thisServer"` and `"allServers"` in `sampling/createMessage`. No removal date had been stated for either, so no commitment to implementers was shortened. For HTTP+SSE, the earliest removal was set at three months after the SEP became Final, with Streamable HTTP as the migration target. The `includeContext` values follow Sampling's schedule in SEP-2577; omit the field or use `"none"`. Removal still takes a Core Maintainer decision.